Adding a ZDR-eligible feature to a request doesn't make an ineligible one qualify. On Claude Platform, Resumable Messages, the Messages API beta that continues a paused turn with a resumption token, are eligible for zero data retention (ZDR), while the model's own data retention requirements still apply. Two features they can be paired with have no ZDR eligibility, whether resumption is turned on or off: message threads and Message Batches.